**Q: Do I have to learn a query syntax to search with Specter in Claude, and then leave the chat to do anything with the results?**

Neither is needed. With the Specter plugin for Claude, a company discovery and research plugin in the Claude marketplace, you describe what you are looking for in plain English. Specter's listing says the follow-up work also stays within your conversation. There you can find contact details, build lists of companies and people, and revisit saved searches to discover new matches. The plugin's tools include `get_person_email`, `create_list` and `create_saved_search`, whose names correspond to contact details, lists and saved searches.